**The per-user process limit on a runner host**

One of the limits that can apply to a Claude Code self-hosted runner follows the user ID instead of a container, Pod, or systemd unit. Any other program on the host under the runner's user ID draws from the same allowance, threads count alongside processes, and root is exempt from enforcement. That limit is `ulimit -u`, and its place is the shell or service that launches the runner. Runners run Claude Code cloud sessions for self-hosted environments, available as a public beta to Team and Enterprise plans.